**Q: My Claude Code project has just one repo, so its cloud threads should honor the hooks and permission rules I committed in `.claude/settings.json`, right? They seem to be ignored.**

They are ignored, and that is expected. In a Claude Code cloud thread in a project, three parts of a repository's shared settings file, `.claude/settings.json`, don't apply: the permission rules, the hooks, and the `env` block that sets environment variables. The number of repositories makes no difference here, so a project with one repository behaves like a project with many. You may be thinking of the rule for other cloud sessions, which read that file if they started with one repository and none was added since. Project threads are an exception to it and load less of the file.